**Q: Nightly Zoom reports, plus getting events into our backend. Which Zoom options?**

Those are two separate problem types in the choose-zoom-approach skill, which is part of the partner-built Zoom plugin for Claude in Anthropic's knowledge-work-plugins repository.

Nightly reports fall under the Zoom REST API. The skill names it as the primary surface, meaning the main Zoom integration option, for deterministic backend automation, account management, reporting and scheduled jobs. A nightly report is both reporting and a scheduled job.

Getting events into your backend has its own row in the skill's decision table. For event delivery to a backend, it names Webhooks or WebSockets, listing the two as alternatives.